**Q: Does the hosted checkout URL pass through the model in Claude Commerce Agents?**

It does not. In Anthropic's anthropics/commerce-agents repository, `checkout_handoff` is what you implement to return the platform's hosted checkout URL for a cart, or one entry per seller in a marketplace. The executor adds whatever it returns to the checkout card's payload after the model's call, so the URL never passes through the model. Two practical details go with this. The example cards link only `https` URLs. And when payment completes, you should queue an app event on the session so that the next turn of the conversation knows about it.